At a conference, a father asks why his daughter is in the lower reading group and whether she can move out of it. If her teacher used the `k12-lesson-differentiation` skill from anthropics/k12-teacher-skills, the Flexible Grouping section of the ELA plan holds both answers. It lists the current tier assignments. It gives the evidence or basis for placement, for example "Placed based on prior writing sample / ORF score / exit ticket on [standard]", where an ORF score is one kind of reading data. When the teacher had no such data, the basis reads "Default profile applied — no diagnostic data available". The section must also state explicitly that groups are revisable after the formative check, which consists of a mid-lesson checkpoint and an exit ticket. The teacher can therefore show the basis and explain when placement may change.